If a contributor to the claude-code-playground project learns something that makes their representations to Anthropic, PBC inaccurate, they have agreed to tell the company. The duty covers any facts or circumstances the contributor becomes aware of, and inaccuracy "in any respect" is enough to trigger it. One such representation is that each submitted Contribution is the contributor's original creation. The commitment is made in section 8, titled "Notification", of the repository's Individual Contributor License Agreement v2.2.